**Is there a quick way to tell which permission my Admin API key is missing when the Claude Desktop config endpoint says 403? I'd rather not guess.**

Look at the response body. When the Admin API's `desktop_config` endpoint returns `403` because of a missing scope, the message spells out the scopes your key currently has along with the one the request requires. For the Enterprise Admin Console configuration of Claude Desktop, reading takes `read:desktop_config` and replacing takes `write:desktop_config`. With curl 7.76 or later, `--fail-with-body` keeps that message, while plain `--fail` throws it away. Bear in mind that scopes are not the only cause: the same `403` status also appears when the key isn't an organization-level key.